**"AI-Powered Team Chat Bot with LLM Integration" (Zoom plugin use case)**

"AI-Powered Team Chat Bot with LLM Integration" is a use case included in the Zoom plugin, which lives at `partner-built/zoom-plugin` in Anthropic's knowledge-work-plugins GitHub repository. It describes how to build a bot for Zoom Team Chat that relies on a large language model, either Claude or GPT, for natural language understanding. The bot can be chained with other Zoom skills, so a single chat message can pass through the chatbot skill, the language model and a skill such as `zoom-rest-api`.